**Q: How big is the library behind Wiley's connector for Claude? I assumed it was a small sample of a few thousand papers.**

It is much larger than that. Scholar Gateway, the Wiley connector that lets Claude draw on snippets of scientific research papers, makes more than 3 million peer-reviewed journal articles available. That figure is not a fixed ceiling, because additional collections, databases and new articles are being added all the time.

Two conditions apply. Scholar Gateway is in Beta and covers Wiley content only, with other publishers' sources announced as coming later. Using it also requires a Wiley subscription that allows AI access, subject to a trial period.